Up to half of a property manager's workday can go to communicating with three groups: residents, owners, and vendors. That estimate helps explain why a property management software company would apply Claude to message handling. It appears in Anthropic's case study of AppFolio, where it is attributed to the company's Principal Product Manager, Teddy Ho.